**`auto` reads session content as material, not as orders**

`auto`, the Claude Managed Agents policy that has the server evaluate tool calls, assesses what is in the session instead of following it as instructions. Four kinds of content do not count as the developer's intent: tool results, fetched webpages, MCP server responses and messages passed between session threads. They remain readable to the server, however, and the text in them can influence a decision, even in the direction of allowing a call.